While reviewing prompts for a three-clip jewelry commercial, a video editor named Anneke considers appending a paragraph to each one that lists which props must be present and which must be gone.

That kind of addition is a state-lock block, and the narrative-arc reference of the QuickDesign skill (in the anthropics/claude-plugins-community repository) says not to add one. Its reasoning is that the action line, the one sentence prescribing what happens in a segment, already constrains props by what it includes or excludes. If the action says "she bites the crystal", the crystal is present.

One limit matters for Anneke. When the desired state conflicts with the reference image, the reference image wins. For a significant state change that the image contradicts, the guidance is to generate a state-matched reference via nano-banana-2 for that segment, at about 24cr per edit at 2K.